**When a Claude Agent SDK agent ignores files such as output styles and slash commands**

Placing configuration files on disk does not by itself make them available to a Python Claude Agent SDK agent. The authors of the Claude Cookbook chief of staff agent notebook (September 12, 2025) identified this while debugging: output styles in `.claude/output-styles/`, slash commands and every other filesystem-based setting stayed unloaded without one explicit option. The fix they gave was to include `"project"` in the `setting_sources` list of `ClaudeAgentOptions`, written as `setting_sources=["project"]`.